# Questions about admin authority in Claude for Government

**Can a finance colleague get a Billing role, or an engineer a Developer role?**
No. A Claude for Government organization offers only User, Owner and Primary Owner. Users work with the Claude products without admin access. Owners enter the organization admin portal and manage users, seats and settings. Primary Owners do all of that, and additionally grant or remove the Primary Owner role and change a Primary Owner's seat tier, the assignment that controls models and usage.

**Is tenant administrator a fourth role?**
It is not an organization role at all. Tenant administrator access is its own tenant-level membership, and the Admins page is where it is managed.

**What can a tenant administrator do about Primary Owners?**
They can grant the role, remove it and change a Primary Owner's seat tier, except in an organization that manages its own billing account.

**Why did the Role dropdown reject a change?**
The dropdown on a user's card enforces four safeguards:

- Your own role is off limits to you.
- Owners move people between User and Owner only, and cannot grant or remove Primary Owner.
- The sole active Primary Owner can't be demoted until a second person has been promoted to Primary Owner.
- A deactivated user must be reactivated before promotion to Primary Owner.

**Our last Primary Owner can no longer sign in. Who appoints a new one?**
A tenant administrator can promote a replacement. An organization that manages its own billing account contacts Anthropic instead. Managing users and settings continues in the meantime, since Owners and tenant administrators retain that ability.